How does a caller learn the ID of a Slack channel whose setup succeeded but whose settings failed to apply? The Claude Tag API (beta, available to Claude Enterprise organizations only) puts an ID such as `slch_011CZkZmRt4vNq8sHbYw2KdX` in the error response. After a `409` with `slack_channel_set_up_settings_conflict`, that ID isn't dependable, because another change overlapped the request and might have replaced or removed the channel. The field to read is `error.details.slack_channel_id`.